An administrator who already holds a new AWS KMS key and wants Claude data encrypted with it should first consider scope. If protection is applied to a particular workspace, after adding the key and verifying it, the product is Claude Platform. If a single key, the only one allowed, applies organization-wide, the product is Claude Enterprise. Both setups are forms of the feature called customer-managed encryption keys, or CMEK.